"Confirm Required Credentials", step 2 of the Video SDK Web runbook in the Zoom plugin for Claude, lists three things that a Zoom Video SDK Web app needs. The first is the Video SDK app credentials, meaning the SDK Key and Secret, stored server-side. The second is a session JWT token generated by the backend. The third is a set of session fields resolved before the join: `sessionName`, `userName` and the role type.